EFS and HIPAA do not go together. Enterprise Frontier Safeguards, Anthropic's beta Zero Data Retention offering for Claude's most capable models, is not a HIPAA-eligible service. Your Business Associate Agreement (BAA) doesn't cover it either. The practical rule is that a workspace using EFS must never be sent protected health information (PHI).